**"Connection dropped" in Claude Code. Where do I start looking?**

Read the error text first if you connect through the Anthropic API. Claude Code 2.1.311 (October 26, 2026) improved the "Connection dropped" API error to say where to look first. It points to the proxy or gateway when one is in use, and otherwise to the VPN or firewall. The improvement applied to the Anthropic API only. Bedrock, Vertex and Foundry were unchanged, so on those platforms the error didn't gain this guidance.